To get a reply with no reasoning at all from Claude Opus 5 or Claude Haiku 5.5, keep effort at `high` or below and set one field on the Messages API request. Above `high`, these two models don't allow thinking to be turned off. The field is `thinking.type`, and the value they accept is `disabled`. This Anthropic Python SDK call uses Claude Opus 5:

```python
import anthropic

client = anthropic.Anthropic()

response = client.messages.create(
    model="claude-opus-5",
    max_tokens=1024,
    thinking={"type": "disabled"},
    messages=[{"role": "user", "content": "Reply with one label, bug or feature request: the app crashes on login."}],
)
```